**Q: In the TypeScript Claude Agent SDK, can I make Claude see a custom tool's full schema from the start rather than fetching it later?**

Yes, with `alwaysLoad: true`. Tool search is on by default and defers SDK MCP tools, so Claude normally sees only a tool's name in a compact list and loads the full schema on demand. Passing `alwaysLoad: true` keeps the full schema in the initial prompt. The setting has two possible homes: the `extras` argument of `tool()`, or the options of `createSdkMcpServer()`. This example uses the server options, with `getTemperature` being a tool defined through `tool()`:

```typescript
const weatherServer = createSdkMcpServer({
  name: "weather",
  version: "1.0.0",
  tools: [getTemperature],
  alwaysLoad: true
});
```